**I redeployed the code behind our custom tool twice and the session still won't move past `requires_action`. What else is there to look at?**

Look for a tool confirmation that you haven't given. In Claude Managed Agents (beta) on a self-hosted sandbox, a custom tool call that needs your confirmation leaves the session `idle` with stop reason `requires_action`. That is exactly how the session looks when no worker or client serves the tool, so the status and stop reason alone can't tell you which cause you have. Redeploying addresses only the unserved-tool case. When a worker or client does serve the tool and the call still hasn't returned, the pending confirmation is the remaining explanation, and the session is waiting on you.